**Conventions of the Claude apps gateway admin API**

The Claude apps gateway admin API mirrors the conventions of Anthropic's Admin API. Cap amounts are whole-number strings of USD cents, so `"10000"` is $100, and a `POST` with any other `currency` is rejected with `400`. Errors use this envelope:

```text
{type: "error", error: {type, message}, request_id}
```

Admin responses carry a `request-id` header whether they succeed or fail, and error bodies repeat the value as `request_id`.